In the Bio-Research plugin, which lives in the bio-research folder of Anthropic's anthropics/knowledge-work-plugins GitHub repository, `~~category` is a placeholder written into the plugin's files. It stands for whatever tool the user has connected in that category. The placeholder `~~literature`, for example, might refer to PubMed, to bioRxiv, or to any other literature source that has an MCP server behind it.